**Does the follow-up call use a different `resumption` type, something like "resume" instead of "enabled"?**

No, the type is `"enabled"` on both requests, and the token is the difference. In Resumable Messages, a beta feature of the Claude API, the request that opens a turn sends `"resumption": {"type": "enabled"}` with no token, plus the `resumption-2026-10-08` beta header. A resuming request adds the token from the paused response. In the Python SDK, both calls go through `client.beta.messages.stream(...)` with the same `betas` list:

```python
# Opening request
resumption={"type": "enabled"},
betas=["resumption-2026-10-08"],

# Resuming request, where resumption is paused.stop_details.resumption
resumption={"type": "enabled", "token": resumption.token},
betas=["resumption-2026-10-08"],
```

Here `paused` is the final message of the response that paused. Its complete blocks, if any, also go back in an `assistant` message.